**Connecting an AI agent to the macOS desktop**

An AI agent that needs to interact with a Mac's desktop requires something that links it to the operating system. The Claude marketplace lists a server built for that job: MacOS-MCP. Described in its listing as lightweight and open source, it is a Model Context Protocol (MCP) server that sits between AI agents and macOS and serves as the bridge from one to the other.